Can an app remove a user profile after creating it on the Google Cloud platform that Anthropic runs? Don't count on it. Delete is missing from the documented user profile operations for Claude Models on Google Cloud (Anthropic managed). The four that are supported are update, list, retrieve and create. Even those four depend on the route taken: they work through an up-to-date SDK client or through direct calls to the organization-level base URL, while outdated clients fail.